**One deployment split across four slash commands**

State management, sequential execution, error handling and clean separation of concerns can be illustrated by dividing a deployment among four Claude Code slash commands that share `.claude/deployment-state.local.md`. An initialize command points the user to `/deployment-validate`, which points to `/deployment-execute`, which in turn points to `/deployment-cleanup`, the last in the chain. Showing those four qualities is the stated aim of the "Complete Deployment Workflow" example, found in advanced-workflows.md within the command-development skill of the plugin-dev plugin (anthropics/claude-plugins-official).